A teammate who clones a repository and reruns `ant apply` will create duplicate Claude Managed Agents resources if the record of existing IDs was never committed. That record therefore travels with the definition files. Production code, however, should not depend on it: the agent ID, the environment ID and, for a scheduled agent, the deployment ID are moved a single time into env vars or app config. They are found under keys matching the plan's paths, like `resources["./agents/<name>.md"].id`, inside `claude-lock.json`.